**Covering several routes with one tunnel certificate**

An MCP tunnel in Claude Enterprise that has several routes needs a server certificate that covers each of them. When you issue the certificate yourself, a route's hostname is covered if it appears as a `DNS:` entry or if the wildcard for your tunnel domain does. Before deploying, list the entries with OpenSSL 3 by printing the `subjectAltName` extension of `tls.crt`:

```bash
openssl x509 -in tls.crt -noout -ext subjectAltName
```